# How to bring up the OpenShell gateway for the claude-quickstarts `openshell/` demo

The `openshell/` demo in anthropics/claude-quickstarts runs each Managed Agents session in an NVIDIA OpenShell sandbox, managed by a local gateway whose config is `~/.config/openshell/gateway.toml`. Restarting the gateway stops every running sandbox, so restart only when no session is live.

**1. Confirm that a gateway answers.** `start.sh` prints `no OpenShell gateway answered` when `openshell sandbox list` fails. Run `openshell status` for the reason. If it reports `No gateway configured.`, register one:

```
openshell gateway add https://127.0.0.1:17670 --local --name openshell
```

For a registered but silent gateway, run `systemctl --user restart openshell-gateway` (`brew services restart openshell` on macOS) and read its log.

**2. Pin the compute driver on a Kubernetes pod.** Left unset, the driver is tried in the order Kubernetes, Podman, Docker, and `KUBERNETES_SERVICE_HOST` in the gateway's environment counts as Kubernetes. A host that is itself a pod logs `sandboxes.agents.x-k8s.io is forbidden`. Set `OPENSHELL_COMPUTE_DRIVER=docker` in the gateway's environment or add the following, then restart:

```toml
[openshell.gateway]
compute_driver = "docker"
```

**3. Handle rootless Docker.** `openshell doctor check` passes, yet `on-work.sh`, the script run for each claimed session, exits 1 about 15s after `(creating)` with `ControlSupervisorStartFailed` and `failed to connect to OpenShell server`. The sandbox's supervisor container uses host networking and dials `127.0.0.1`, which is RootlessKit's loopback, not the host's. This worked on the one rootless host tested:

```toml
[openshell.drivers.docker]
grpc_endpoint = "https://10.0.2.2:17670"
```

```
openshell-gateway generate-certs --output-dir ~/.local/state/openshell/tls --server-san host.openshell.internal --server-san 10.0.2.2
```

After a restart the gateway remains bound to `127.0.0.1`. The fix may not carry over: `10.0.2.2` reaches the host only if slirp4netns runs without `--disable-host-loopback`, and Docker's stock `dockerd-rootless.sh` normally passes that flag. That setup is untested.